**I split our Claude allowlist with `;n=3`. Can the proxy skip one of the extra headers sometimes, and is an "add if missing" rule good enough?**

No on both counts. In Claude's Tenant Restrictions, available to Enterprise plans and Console organizations, a long organization allowlist can be spread over several headers, and `;n=K` on the base header declares how many lines there are. The proxy must send every declared slot. With `;n=3`, all three of these headers have to be on the request:

```
anthropic-allowed-org-ids: <org-uuid>,<org-uuid>,...;n=3
anthropic-allowed-org-ids1: <org-uuid>,<org-uuid>,...
anthropic-allowed-org-ids2: <org-uuid>,<org-uuid>,...
```

As for the rule type, configure the proxy to overwrite these headers on every request instead of adding them only when they are absent.